A startup founder trimming software subscriptions has a test for any vendor: does the company run its own business on what it sells? For Agemo, the answer in Anthropic's case study is yes. Agemo uses CodeWords, its Claude-powered workflow automation platform, internally to build automations for its own product, operations and marketing workflows. Those automations replace manual processes and reduce the company's reliance on SaaS tools, meaning software sold as an online service. Agemo also uses AI to draft emails for new feature launches and to push code for review. Co-founder Aymeric Zhuo explained the habit this way: "We've never been a pre-AI company. We started in the AI phase and our product has AI at its core."